**Windows Bash fixes on Team, Enterprise and API keys**

*Q: I heard Claude Code 2.1.335 fixed Bash problems on Windows, but that the fixes didn't apply to us because we're on a Team plan. Still true? And can the command splitting be switched off?*

It stopped being true one version later. On Windows, Claude Code 2.1.336 (December 3, 2026) extended three Bash fixes from 2.1.335 to also apply on Team, Enterprise and API keys: the long-command fix, the path-hint fix and the working-folder fix. A Team plan on 2.1.336 was therefore included.

As for the splitting, `disableWindowsBashCommandSplit` turns off the command split. It was described as controlling the split, with no mention of the path-hint or working-folder fixes.